**Python SDK, Managed Agents: pin one session to US inference and confirm it took effect?**

Pass a `model` override containing `inference_geo`, then read the value from the create response. Claude Managed Agents is in beta, and the call lives under `client.beta.sessions`:

```python
session = client.beta.sessions.create(
    agent={
        "type": "agent_with_overrides",
        "id": agent.id,
        "model": {"id": "claude-opus-5-6", "inference_geo": "us"},
    },
    environment_id=environment.id,
)
print(session.agent.model.inference_geo)
```

The model `id` appears alongside the pin because the override swaps out the agent's whole `model` object. For the same reason, the agent's `effort` isn't carried over unless you restate it. The geo is validated against the workspace's `allowed_inference_geos` when the session is created. On Amazon Bedrock, most session samples need changes.